Whenever a design agency signs a client, someone clicks through the Claude Console to add a workspace and a sign-in rule. A developer wants a provisioning script to take over.

Workload Identity Federation lets the script trade its identity provider's JWT for an Anthropic token under a federation rule. That rule needs the `org:admin` OAuth scope, which grants full Admin API access (such as organization members, invites, workspaces, and API keys) apart from a few requests. The rule must target a service account with `organization_role=admin`.

Two limits shape the script. An `org:admin` access token can only create or modify federation rules scoped to `workspace:developer` or `workspace:inference`, so per-client rules with those scopes are possible, while another `org:admin` or `workspace:manage_tunnels` rule is not. The token also cannot update an issuer that backs a rule with any other scope.